**Q: Doesn't Claude Code fetch background task results with `TaskOutput`? My notes say so, but after upgrading I never see it called.**

Your notes describe older versions. `TaskOutput` used to retrieve the output of a background task, but it was removed in Claude Code v2.1.277. What happens instead is that Claude opens the background task's output file with `Read`, the built-in tool for reading the contents of files. So on v2.1.277 or later, expect a `Read` call on that output file at the point where your notes predict `TaskOutput`. Any permission rule or hook matcher of yours that names `TaskOutput` refers to a removed tool on those versions.